**`BetaManagedAgentsBedrockMCPElicitationResponse`**

`BetaManagedAgentsBedrockMCPElicitationResponse` is the type for an MCP elicitation response in the beta Managed Agents API on Amazon Bedrock. It is an answer to a request from an MCP (Model Context Protocol) server, and it takes one of three variants: accept, decline or cancel.

```
BetaManagedAgentsBedrockMCPElicitationResponse =
  BetaManagedAgentsBedrockMCPElicitationAccept
  or BetaManagedAgentsBedrockMCPElicitationDecline
  or BetaManagedAgentsBedrockMCPElicitationCancel
```